**Domain fields in the Messages API and in Managed Agents**

`allowed_domains` and `blocked_domains` restrict the hosts that the `web_search` and `web_fetch` tools can reach, and they exist in two Claude Platform products. In the Messages API, a developer sets one of them on the `web_search` or `web_fetch` tool in the request. In Claude Managed Agents (beta header `managed-agents-2026-04-01`), the same fields belong on the agent toolset, and each list there is limited to 64 domains.